**Heavy resource use on a large codebase**

Working on a big codebase can make Claude Code consume a lot of CPU or memory. Three steps are recommended when that happens. If the project has large build directories, consider listing them in `.gitignore`. When one major task ends and another begins, quit Claude Code and start it again. To shrink the context during a session, run the `/compact` command at regular intervals.